The Claude Code analytics dashboard for Claude for Teams and Claude for Enterprise plans is located at claude.ai/analytics/claude-code. Admins and Owners of the organization can view it. It includes usage metrics, contribution metrics with GitHub integration, a leaderboard and data export. This address is for Teams and Enterprise organizations; API customers on the Claude Console use a different dashboard.